A logistics analyst watches his company's assistant commit to a five-step plan, learn at step two that the warehouse is closed, and push on anyway because the component that planned is not the one executing. Anthropic's October 2026 article on folding subagents into the main agent loop addresses this. In the single loop design it recommends, the model writes its plan into its context on the first turn and revises it as tool results come in. Anthropic calls this the main change from a setup with an orchestrator and specialist agents: the model that writes the plan also carries it out, so it can alter the plan mid-turn. Because everything the agent has learned stays in one context, Anthropic says the design also moves teams toward an agent that understands a user's high-level goals and acts on their behalf.